**Q: How do I see which agent combinations my eval actually covers? And what if we can't export traces?**

Anthropic's single-agent-loop-kit includes a script for this, run in the baseline step:

```bash
python3 <skill folder>/scripts/chain_coverage.py <traces file> .claude/hillclimb/<flow> baseline --exclude <router>
```

In the command, `<flow>` is the short name given to the eval. The output lists each set of agents that run together in production, which the skill calls a chain, then the tasks that ran that whole set in the baseline, and whether those tasks pass. When no trace export exists, the skill tells Claude to take the chains from the router's rules and from the prompts that mention other agents, and to say that they are inferred.